**Storing your own data in a `SKILL.md` file**

Teams that keep catalog or entitlement information about their skills can store it in the skill file for their own tools to read. The place for it is the `metadata` frontmatter field. Claude Code takes no action on what the field holds. Two rules apply: the value has to be a YAML map, because Claude Code discards anything else, and the keys should differ from frontmatter field names like `paths`.

```yaml
---
description: Deploy the application to production
metadata:
  catalog: release
---
```